Three teams at a legal-research startup share one Claude integration, and each team tunes its calls differently. When an answer looks odd, Tomás digs through git history to guess which settings that call used.

He can read them off the call's OpenTelemetry span instead. A span is the timed record that the Anthropic Python SDK emits for each request, and its request attributes describe what was asked for. `gen_ai.request.model` and `gen_ai.request.max_tokens` are there on a Messages API span. Others appear only when the caller set them:

- `gen_ai.request.temperature`, `gen_ai.request.top_p`, `gen_ai.request.top_k`
- `gen_ai.request.stream`
- `gen_ai.request.reasoning.level`, which is the effort setting
- `anthropic.thinking.type`
- `anthropic.beta`

If `gen_ai.request.temperature` is absent, the call did not set a temperature. SDK tracing is in beta, and these attribute names can change between versions.